**Bash and file tools run fine under the `ant` CLI worker, but the agent can't see its memory store. Did I miss a flag?**

The CLI is behaving as designed. For a Claude Managed Agents self-hosted environment, the `ant` CLI worker supplies a fixed set of built-in tools, which is why your tool calls succeed, but it does not mount `memory_store` resources. A memory store is content that Anthropic hosts and that has to be copied into your sandbox for the session.

The component that does the copying is `EnvironmentWorker` in the Python, TypeScript or Go SDK, so move these sessions to one of those workers. The C#, Java, PHP, Ruby and Rust SDKs have no such support. Also check your platform: self-hosted sessions on Claude Platform on AWS and on Claude Models on Google Cloud (Anthropic managed) can't use memory stores.